An operations lead at an advertising agency reviews every add-on before his team installs it. A media buyer has asked for an ads-planning plugin, and he has two questions: who stands behind it, and what kind of tool is it filed as?

The Claude marketplace listing for PPC & Paid Media Skills - Automations.app answers both. The maker is Automations.app, and the plugin's developer tier is Verified. The marketplace explains that label in these words: "Verified plugins come from developers whose identity Anthropic has verified." So the tier tells him that Anthropic has confirmed the identity of the developer. As for classification, the plugin appears under two categories, Marketing and APIs. He can note the maker, the Verified tier and both categories in his review.